After a furniture rental company bought a competitor, Selin received an ID said to belong to the competitor's Claude organization. To see whether it's real, she requests that organization's settings and plans to read "Not Found" as "fake ID."

The result can't support that conclusion. The Compliance API's effective organization settings endpoint, `GET /v1/compliance/organizations/{org_uuid}/settings`, gives one identical 404 Not Found in four cases:

- The organization is unknown.
- The ID isn't a valid UUID.
- The organization sits outside your parent organization's tree.
- Your parent organization lacks access to the endpoint.

A 404 therefore doesn't reveal whether an organization exists. The competitor's organization could be real and simply not linked under Selin's parent. To learn which organizations her Compliance Access Key covers, she can call `GET /v1/compliance/organizations` and look for the ID among the `uuid` values.